After years inside a bank's legal department, Marcus opened his own practice and expected to fill out the usual questions about reserves and who approves settlements. In the litigation-legal plugin from Anthropic's claude-for-legal repository, the `/cold-start-interview` skill does not put those to a solo user. Section S2 of its solo path, Client expectations and economics, replaces what the in-house path calls risk calibration, reserve methodology and the settlement authority ladder. The skill's reasoning is that solos don't run reserves and don't escalate to a GC (general counsel); the same decisions show up as client-facing economics. So Marcus is asked about his fee structure, how he updates clients, his settlement posture with them, how he judges case value or exposure, and whom he calls for a second opinion.